Two colleagues at the same company have different jobs waiting. The product counsel has to write up a privacy assessment for a launch in the format the team already uses. The support lead has a user asking for a copy of their data and wants to follow the steps in order.

The privacy-legal plugin in Anthropic's claude-for-legal repository has a command for each:

```
/privacy-legal:pia-generation
/privacy-legal:dsar-response
```

The first generates a PIA, or privacy impact assessment, in the team's house format. It covers structured intake, risk analysis, regulatory classification and a recommendation.

The second walks through a DSAR, a data subject access request, in four stages: verify, locate, assess exemptions, and draft the response letter.

Both results are drafts that a lawyer reviews and decides on. The plugin does not present them as legal conclusions.